**Life Sciences Verification Program (LSVP) and the Claude Science move**

Life Sciences Verification Program (LSVP) access carries over from the standalone Claude Science app to Claude Science in Claude. For Team and Enterprise plans, the organization's approval stays in place. On Enterprise, who has access continues to depend on the custom roles the program is assigned to. Members unsure of what they have can ask their admin.